A founder has settled on a name for her new line of ceramic cookware and asks the company's in-house lawyer for a quick yes or no before she orders packaging. The lawyer wants a fast look at the risks but knows a quick look cannot deliver a yes.

The `clearance` skill in the IP Counsel plugin (`ip-legal`), part of Anthropic's GitHub repository anthropics/claude-for-legal, is built for that fast look. It is a trademark clearance first pass with two parts. One is a knockout check for problems inherent in the mark itself. The other is a search for similar marks. The result is a list of flags for an attorney to review, not a clearance opinion. The skill states that it never concludes a mark is clear, so the lawyer gets issues to weigh and the decision remains with counsel.